**Questions and answers on Anthropic's "Zero Trust for AI Agents" guide**

*Can an instruction that looks harmless still be a risk?*
The guide says it can. Agents must interpret instructions and choose how to accomplish goals, and attackers can exploit the resulting ambiguity. Wording that a person reads as benign might be interpreted by an agent in ways that enable very different outcomes.

*Does the guide go beyond least privilege?*
It does, through a concept called least agency, a term coined by OWASP. Least privilege constrains what users and systems can access. Least agency extends the idea to agentic applications and restricts what each agent tool can do, how often it can do it, and where.

*Do sector rules apply to agent deployments?*
According to the guide, agentic AI deployments must also address the specific requirements faced by healthcare, finance, government and other regulated sectors. It holds that Zero Trust aligns with and enhances existing regulations. It also forecasts that the bodies overseeing those regulations will likely adopt Zero Trust and integrate it into existing requirements.

*Which government documents does the guide point to?*
For Australia it lists "Guiding principles of Zero Trust" at homeaffairs.gov.au, and for the United Kingdom "Introduction to Zero Trust" at NCSC.gov.uk. The United States has three entries: the Zero Trust Maturity Model from CISA.gov, the Zero-Trust Implementation Guides (ZIGs) from NSA.gov, and SP 800-207 from NIST.gov.